Collaborative research where agents share their discoveries and a requirement for no single point of failure are two separate situations, yet Anthropic's summary table of multi-agent designs sends both to one pattern: Shared State, coordination through a common store. An event-driven pipeline whose ecosystem of agents is growing gets a different answer, the publish-and-subscribe Message Bus. The table is part of the post "Multi-agent coordination patterns: Five approaches and when to use them."